**Retrieving One Environment with the Claude API (Beta)**

The Claude API treats an environment as a resource with its own ID, and the Get Environment endpoint is the read operation for a single one. It belongs to the beta part of the API. The request is a plain GET:

```
GET /v1/environments/{environment_id}
```

Only one path parameter exists. It is called `environment_id`, it is a string, and it selects the environment to fetch. Anthropic's example environment has the ID `env_011CZkZ9X2dpNyB7HsEFoRfW`, which begins with the prefix `env_`.

A successful call yields a `BetaEnvironment` object. This is a unified Environment resource, meaning that cloud environments and self-hosted environments are both represented by the same object type. A developer does not need one retrieval endpoint for each kind.

Anthropic's sample 200 response shows ten fields at the top level:

| Field | Value in the sample |
|---|---|
| `id` | `env_011CZkZ9X2dpNyB7HsEFoRfW` |
| `archived_at` | `null` |
| `config` | a nested object |
| `created_at` | `2026-03-15T10:00:00Z` |
| `description` | `Python environment with data-analysis packages.` |
| `metadata` | `{}` |
| `name` | `python-data-analysis` |
| `type` | `environment` |
| `updated_at` | `2026-03-15T10:00:00Z` |
| `scope` | `organization` |

Two different `type` fields are worth keeping apart. The outer `type` reads `"environment"` and labels the resource itself. Inside `config` is a second `type`, which reads `"cloud"` for the sample's cloud environment. That same `config` object also holds two further objects, `networking` and `packages`.